# Comparison: Claude for Excel, PowerPoint and Word Versus Claude for Outlook

Claude for Microsoft 365 is Anthropic's name for four add-ins. In the announcement titled "Collaborate with Claude across Excel, PowerPoint, Word and Outlook," three of them shared one release stage and the fourth had another.

| | Claude for Excel, PowerPoint and Word | Claude for Outlook |
|---|---|---|
| Release stage at the announcement | Generally available | Public beta |
| Plans | Paid plans | All paid plans, in beta |
| Microsoft AppSource listing | One listing for all three apps | A separate listing |
| Where admins deploy it | Microsoft admin center | Microsoft admin center |

The release stage is the main difference. Anthropic said that the Excel, PowerPoint and Word add-ins were generally available "with the controls IT admins and organizations need." Outlook was labeled a beta.

Packaging follows the same three-and-one split. An admin who deploys the shared AppSource listing gets Excel, PowerPoint and Word. Adding Outlook takes the second listing, so covering all four apps means deploying two listings, and both can be deployed from the Microsoft admin center.

Eligibility is where the two groups are alike. Anthropic stated that all Mac and Windows users on paid plans can access Claude for Microsoft 365, and that the Outlook beta is available on all paid plans.